**Q: My colleague says hospitals across Europe were already using Medkit by the time the hackathon winners were profiled. Is that accurate?**

That overstates it. Anthropic's June 15, 2026 article on the winners of the Built with Opus 4.7 Claude Code hackathon said that Medkit was gaining traction, but the pilots it described had yet to begin. Three medical faculties and a pharma company were set to start running pilots in the coming weeks, and all four were based in Istanbul. That is also where creator Bedirhan Keskin is based. Medkit is his first-place project, a tool in which medical students practice diagnosing and treating simulated patients.